`status="inactive"` is the argument that deactivates an API key through the Claude Admin API. In the Python SDK it goes to `client.organization.api_keys.update`, whose first argument is the key's `apikey_...` ID. That method also takes `name`, which renames the key, and both arguments can be sent at once. The returned object reports the key's `id`, `name` and `status`.

```python
client = anthropic.Anthropic()

api_key = client.organization.api_keys.update(
    "apikey_01Rj2N8SVvo6BePZj99NhmiT", status="inactive", name="New Key Name"
)

print(f"status: {api_key.status}")
```